An API key or access token from the session's organization (the organization that runs a Claude Managed Agents session, in beta) must not be swapped in for another organization's key in a `limited` cloud sandbox. When sandbox code calls the Claude API with such a credential, the agent's tool settings, approvals, and budget do not apply to the call. Any session-organization keys already present should also be removed in a separate job, with their remaining calls moved out of the sandbox.